"Every Day at Four" is a Claude for Teachers workflow in which an elementary school teacher arranges recurring coaching on their teaching. Setup consists of one spoken brief: the teacher says aloud what the routine should be. From then on, Claude carries out the routine every school day at four, analyzing the day's lesson and coaching the teacher on it.